**Fly Machines deployment of a Claude Agent SDK agent**

Fly Machines can host the Python Claude Agent SDK research agent from the Claude Cookbook notebook "Hosting your agent", using the notebook's unchanged `hosting/Dockerfile`. Three commands do it, and the first runs from the `claude_agent_sdk/` directory:

```bash
fly launch --dockerfile hosting/Dockerfile --no-deploy # run from claude_agent_sdk/
fly volumes create data --size 1
fly deploy
```

The deployment exposes port 8000 and gives you a URL. Storage has to be mounted at `/data` for sessions to persist.